**Was the Claude Academy human-agent teams course written by AI?**

No, humans wrote and researched all of the content in "Building Effective Human Agent Teams (Beta)". Agents did take part, though: they helped refine the animations and the exercise ideas. The Claude Academy course was therefore created by a human-agent team, the same kind of arrangement that it teaches about. Its subject is the move from single-player AI, where you ask AI to help with tasks as an assistant, to multiplayer AI, which looks like building a team made up of both people and agents.